**`"action": "decline"` from an `ElicitationResult` hook**

When a Claude Code `ElicitationResult` hook returns `"action": "decline"`, it blocks the user's response to an elicitation, the request for input that an MCP server sends. The MCP server receives `decline`, and the values the user entered are not included. The hook exits with code 0 and prints this object:

```json
{
  "hookSpecificOutput": {
    "hookEventName": "ElicitationResult",
    "action": "decline"
  }
}
```